Hikers using a trail-planning mobile app see "Connection lost" on long multi-day route requests, though short questions work. The app streams from the Claude API, and its networking layer drops the connection if no new words arrive within a set time. The timer restarts only when an event contains text.

During thinking, the stream isn't silent. The Claude API holds it open by sending events with no text in them, such as `thinking_delta` events whose `thinking` value is an empty string. The app receives them, finds nothing to display, and lets its timer run out. Long textless stretches are expected with `display: "summarized"` on Claude Opus 5.6 and Claude Sonnet 5.6, where the summary comes only after the reasoning ends.

Either of two changes works: restart the timer on every event, text or not, or make the timeout longer. The same advice applies to a proxy that waits for text.